**We tried company-wide instructions for Claude for a few weeks and want to go back to having none. How do I get rid of them completely?**

Removal uses the same place where the instructions were written. On a Claude Team or Enterprise plan, someone with at least an Owner role opens the Organization instructions section, clears everything out of the text area, and clicks "Save changes." Both steps matter: empty the field, then save.

Organization instructions are the custom instructions that Claude follows for everyone in your organization in chat, Claude Cowork, and Claude Code. Changes to them may take up to an hour to take effect across Claude products, so the old behavior might linger for a while after you save the empty field.